**Why would the cases in my Claude API eval need a different audit method than the code?**

The difference is size. The harness (the scaffolding that runs the eval) and the grader (the part that scores outputs) are code, and you can read both from start to finish. The case set may hold hundreds of items, and reading each one inline is the wrong approach. Audit it in three tiers instead. Tier 1 is a short script that loads every case and checks the full set exhaustively. Tier 2 is a close read of a sample of twenty to fifty cases. Tier 3, for sets beyond a few hundred items, is one isolated model call per case, with the verdicts aggregated afterward.